**The `command` field of the bash tool**

`command` is the input field that Claude sets in a call to the Claude API bash tool (`bash_20250124`) to say which bash command the application should run. A typical input looks like this:

```json
{
  "command": "ls -la *.py"
}
```

The field is required, with one exception: it can be absent when Claude uses the optional `restart` field, which asks for the bash session to be restarted.